**Q: My archive request was refused on self-hosted Claude Managed Agents. Also, archiving keeps the session's files around, doesn't it?**

On the refusal, check the session's state. Your server can refuse to archive a session while it's `running`, so wait until it has left that state and try again.

On the files, no. Archiving removes the session's volume, which takes the contents of `/workspace` with it. Copy whatever you need out of `/workspace` before you send the archive request. The safe order is to wait for the session to stop being `running`, copy the files, and archive last. If you plan to delete the session afterward and it uses a memory store, leave 2 minutes between archiving and deleting so that the sandbox can save its changes.